During a recorded video call with outside vendors, a product manager shares his screen and notices too late that a terminal window shows his Claude credential in full. He has no proof that anyone copied it and wonders whether to wait and watch.

Suspicion is enough: a Claude API key that may be compromised should be revoked immediately, since anyone who uses it incurs charges on his account. The steps take place in the Claude Console:

1. Log in to the Claude Console account.
2. Go to the API keys page at platform.claude.com/settings/keys.
3. Click the menu, shown as three horizontal dots, next to the key in question.
4. Select "Delete API key."